The end-of-turn check in the autonomy block, a system prompt addition for Claude Fable 5.1, directs the model to look at its last paragraph before finishing. A plan, an analysis, a question, a list of next steps, or a promise about undone work found there means the work gets done now, with tool calls. Retrying after errors and gathering missing information count as part of that. A long context or session is no reason to stop; only a complete task, or a block on input that the user alone can provide, ends the turn.